Lucien, a junior developer at a travel agency, is writing a summary that lists where each Claude setting in Slack comes from, with an identifier beside every level. For two of the levels he cannot find any identifier to print.

He is working with the `anthropic_beta_claude_tag_slack_channels` data source of the Anthropic Terraform provider, a public beta. In its schema, the `default` and `slack_default` members of `items.sources.guest_policy` and `items.sources.instructions` have no nested attributes listed. There is no field inside them to read.

The channel and workspace members are different, because they carry identifiers. `slack_channel` and `slack_parent_channel` each have a `slack_channel_id` starting with `slch_`. `slack_workspace` has a `slack_workspace_id` starting with `slws_`, and `slack_grid_channel` has a `slack` object with Slack's `channel_id` and `workspace_id`. Lucien prints only the level's name for `default` and `slack_default` and leaves the identifier column blank.